An interval running from 0.03 to 0.21 excludes zero, so a hillclimb eval report (claude-api skill, state schema v2) marks that difference between a variant and its reference as significant. The verdict travels in `state.json`, which an adapter hands to the `report.html` renderer, together with the average per-case difference, the Wald confidence bounds and the number of cases shared by both variants:

```json
{ "mean": 0.12, "ci_lo": 0.03, "ci_hi": 0.21, "n": 40, "significant": true }
```

Here `mean` is the average of `variant_mean - ref_mean` across 40 shared cases. The type holding these five values is `PairedDelta`.